**The repository isn't in the list**

Halfway through adding her publisher's plugin repository to Claude, Aiko scrolls the picker twice and can't find it. She assumes she mistyped the name.

She is in the **Sync from GitHub** dialog of claude.ai **Organization settings**, which adds a github.com repository of plugins to the organization. The dialog lets her search for the repository or type it as `owner/repo`, and the list contains private and internal repositories.

When a repository is absent, the fix is the Claude GitHub App, which is how organization sync reads github.com repositories. Aiko selects the **Install the Claude GitHub App** link at the bottom of the list. If the list holds no repositories at all, an install button appears there in its place. On GitHub she grants the app access to the repository, then comes back to the dialog to choose it.